**Finding out where limits bite hardest**

At a games studio on Claude Enterprise, several developers have complained that they keep running out of usage. Hiroshi, the studio's admin, can't tell whether this is three loud people or a real trend, or whether next month will be worse.

He opens Organization settings > Usage. The Usage page starts with a time at limit view, which shows how often members are reaching their spend limits. It reports time at limit per active seat for the current month, both for all members and for power users, defined as the top 10% by spend. The figures are plotted against prior months along with a forecast, so Hiroshi can see the direction of travel.

The view also calls out which group or limit type accounts for the most time at limit, telling him where to look first.